**Q: Getting "adaptive thinking is not supported on this model" on a Claude 4.5 model. Fix?**

Claude 4.5 and earlier models offer only extended thinking. If you send them `thinking: {"type": "adaptive"}`, the Claude API refuses the call with a 400 `invalid_request_error` carrying this text:

```text
adaptive thinking is not supported on this model
```

On those models, request extended thinking by using the `enabled` type together with a token budget, replacing `N` with your number:

```text
thinking: {"type": "enabled", "budget_tokens": N}
```

If one codebase calls several model generations, pick the thinking type per model. The `enabled` form that Claude 4.5 and earlier need is rejected by Claude 4.7 and later models.